**An unfamiliar reason for an ended connection**

A back end or agent that sorts ended customer connections by reason may meet a reason that it has no branch for. In Linked billing, within the Claude Platform OAuth beta, such a reason is handled as `other`. The fallback applies to any unrecognized value of `last_revoked_reason.type`. It differs from the rule for `connection_status`, where an unrecognized `type` counts as unknown.